**Q: I've written up my company research for the initiating-coverage skill. What will get checked in it before any charts are drawn?**

Task 4 (Chart Generation) of the initiating-coverage skill in Anthropic's anthropics/financial-services repository starts with an input checklist. It first confirms that the Task 1 company research document exists, then verifies six areas of coverage, each tied to particular charts:

- Company history and milestones, for charts 05 and 06
- Management team and org structure, for chart 07
- Product portfolio, for chart 08
- Customer segmentation, for chart 09
- Competitive landscape, for charts 16, 17 and 18
- TAM (market size) sizing, for chart 15

If Task 1 is missing, the checklist directs that Company Research be completed first.